**Design note: keeping files through a rollback of self-hosted Claude Managed Agents**

A rollback returns a deployment to the release that it ran before an upgrade. Files can become unavailable in three ways during a redeploy, and each has a safeguard that must be in place before the old release starts.

**Deletion by idle cleanup.** Idle cleanup removes a session's `/workspace` files once the session has been idle for a set time. On 0.17.x or earlier, and after any database restore, it can remove files that are still needed. The safeguard is unconditional: turn it off for every rollback. A planned redeploy is no exception, since it can end in a restore. Both releases' files get the change, so the release that ends up starting makes no difference.

**Outputs that the old release can't serve.** This applies if the Files API was used on 0.20.0. While that release still runs, stop giving agents work, let sessions finish, and download the outputs that you need. Clients then stop sending the `self-hosted-files-2026-12-09` beta, because the old release can refuse it.

**Loss when 0.16.x or earlier starts.** Sessions can lose files when one of these releases starts. Copy what you need beforehand. Recovery afterward is available only on Docker Compose, so a Kubernetes deployment depends on the copies.

**Resulting order of work.** A redeploy needs an outage, so schedule one that follows this sequence:

1. Turn off idle cleanup in the old and new files.
2. Download Files API outputs and drop the beta from clients, if it applies.
3. Stop clients, and let running sessions finish if they can.
4. Stop any workers that you started yourself.
5. Copy needed files if the target is 0.16.x or earlier.
6. Replace the new release with the old one.